**How to send an adaptive thinking request with the Claude API Python SDK**

Adaptive thinking lets Claude choose, request by request, whether to reason before answering and for how long. These steps turn it on from Python.

1. Create a client with `anthropic.Anthropic()`.
2. Pick a supported model. This example uses Claude Opus 5.6, whose ID is `claude-opus-5-6`.
3. Pass `thinking={"type": "adaptive"}` to `client.messages.create`. With this value set, one request works on models that think by default and also on models that think only when asked.
4. Walk through `response.content` and print only the blocks whose type is `"text"`.

```python
import anthropic

client = anthropic.Anthropic()

prompt = (
    "Our nightly job fails on the last day of some months, but "
    "not all. It adds one month to the current date. What is the "
    "likely bug?"
)

response = client.messages.create(
    model="claude-opus-5-6",
    max_tokens=16000,
    thinking={"type": "adaptive"},
    messages=[{"role": "user", "content": prompt}],
)

for block in response.content:
    if block.type == "text":
        print(block.text)
```

The type check in the loop matters because the decision to think is made again for every request, so a thinking block may or may not be present.

The feature is stable on these models:

- Opus: `claude-opus-5-6`, `claude-opus-5-5`, `claude-opus-5`, `claude-opus-4-8`, `claude-opus-4-7`, `claude-opus-4-6`
- Sonnet: `claude-sonnet-5-6`, `claude-sonnet-5-5`, `claude-sonnet-5`, `claude-sonnet-4-6`
- Haiku: `claude-haiku-5-5`
- Fable: `claude-fable-5-2`, `claude-fable-5-1`, `claude-fable-5`
- Mythos: `claude-mythos-5-2`, `claude-mythos-5-1`, `claude-mythos-5`, `claude-mythos-preview`